**Vector scores and BM25 scores are not directly combinable**

Vector search and BM25 use different scoring systems. Vector search, the semantic method based on embeddings, returns cosine similarity scores. BM25, the lexical keyword method, returns relevance scores. In a hybrid RAG (retrieval-augmented generation) pipeline such as the one in the Claude Academy course on Claude with Google Cloud's Vertex AI, these numbers cannot simply be combined directly. The course merges the two result lists with Reciprocal Rank Fusion instead, a technique that looks at rank position rather than raw scores.